The entertainment example in Claude for commerce, an open-source blueprint for commerce agents on Claude, has a customer storefront with timed holds, waitlists, transfers, a venue map, and all-in fee disclosures. Its merchant portal, used by the people running the business, provides event pacing, hold releases that add real capacity, and fee-preserving price moves.